**Q: I came across something called DataGrail while browsing Claude plugins. What is it?**

DataGrail is a plugin listed in the Claude marketplace, where it is described as "Secure, production-ready AI orchestration for privacy". The listing has an "Add to Claude" link for adding it. According to DataGrail's description, the plugin automates privacy operations tasks through agentic workflows that run within Claude, and it names data subject reporting and syncing ticket status information into other project tools as examples. The listing also names 24 tools that come with the plugin, such as `search_tickets`, `fetch_cookies` and `search_risks`.